**The `color` field of a Claude Code plugin agent**

`color` is a required frontmatter field that serves as an agent's visual identifier in the UI. It accepts six values: `blue`, `cyan`, `green`, `yellow`, `magenta` and `red`. The plugin-dev agent-development skill in anthropics/claude-plugins-official advises choosing distinct colors for different agents in the same Claude Code plugin and using consistent colors for similar agent types.

```yaml
color: blue
```